**Estimating note: what is inside "$8 to $15 per task" for Claude Opus terminal agents**

A team sizing a terminal agent on Claude Managed Agents may start from Anthropic's Terminal-Bench 3 costs. Claude Opus 4.7, Claude Opus 4.8, and Claude Opus 5 each spent between $8 and $15 USD per task. Over the benchmark's 74 tasks, one pass works out to $592 to $1,110 USD. Four assumptions come with the range.

1. **Tools.** The runs of August 27 to 28, 2026, swapped the platform's built-in tools for two custom ones, a shell and a file editor. The evaluation harness ran both inside the container belonging to each task.
2. **Settings.** Each model ran twice at `high` effort, and the platform otherwise used its defaults for external accounts.
3. **Endings.** Not every attempt finished freely. For Claude Opus 4.7, the output cap ended 11 attempts out of 148.
4. **Pricing.** Anthropic re-priced the usage records one request at a time, at list prices, with the 5-minute prompt cache lifetime.

The fourth item deserves a check against your own timing, because waits longer than the cache lifetime let the cached prefix expire. A separate Anthropic test on other models shows the size this effect can reach. On a 20-issue triage job on the Claude API, Claude Fable 5.2 cost $2.18 USD per session on the 5-minute cache with no pauses, and $20.36 USD when every turn paused for 6 minutes. With those pauses, the 1-hour cache cost $2.61 USD, and the 5-minute cache kept warm by `max_tokens: 0` keep-alive requests cost $2.50 USD. Those amounts describe Claude Fable 5.2 on that job and are not Claude Opus figures.